`max_wait_seconds` is a parameter of the wait tool, the `tools` entry with type `wait_20261101` and name `wait` that accompanies async tools on the Claude Messages API. Async tools let a program run a slow tool in the background on the models that support them, and a wait call is a call Claude makes to this tool. Anthropic's Python example sets the parameter from a constant and places the entry last in `tools`, after its two custom tools.

```python
MAX_WAIT_SECONDS = 600

wait_entry = {"type": "wait_20261101", "name": "wait", "max_wait_seconds": MAX_WAIT_SECONDS}
```